A `JsonValue` passed to a builder method in the Anthropic Java SDK sets a documented JSON body parameter or property to a value that is undocumented or unsupported by the SDK. As an illustration, this Claude API request sends a string for `stopSequences`, whose documented form is a list:

```java
MessageCreateParams params = MessageCreateParams.builder()
    .maxTokens(1024L)
    .addUserMessage("Hello, Claude")
    .model(Model.CLAUDE_OPUS_5_6)
    .stopSequences(JsonValue.from("STOP"))
    .build();
```

On a Messages request, the technique fails for `model`, `maxTokens` and a non-null `thinking` value.